Internal use is the default boundary, so a company that has been cleared to switch the feature on has not thereby been cleared to offer it to customers. Offering it to them is possible only when Anthropic approves the company for that purpose. A company with no approval of any kind cannot turn the feature on, even for its own staff. Both rules belong to the beta program named Enterprise Frontier Safeguards, or EFS.